`isAllowed`, the TypeScript form of Anthropic's example URL check for Claude's beta browser toolset, accepts `about:blank`, gives schemeless URLs `https://`, and converts `\` to `/` as a browser would. Unparseable URLs fail, and so does anything other than `http` or `https` on a listed host or its subdomain. It is an example, not a production policy.

```typescript
const ALLOWED_HOSTS = ["example.com", "iana.org"];
const SCHEME_PREFIX = /^[a-z][a-z0-9+.-]*:/i;

function isAllowed(url: string): boolean {
  if (url.toLowerCase() === "about:blank") {
    return true;
  }
  const withScheme = SCHEME_PREFIX.test(url) ? url : `https://${url}`;
  const parsed = URL.parse(withScheme.replaceAll("\\", "/"));
  const host = parsed?.hostname ?? "";
  const listed = ALLOWED_HOSTS.some((name) => host === name || host.endsWith(`.${name}`));
  return (parsed?.protocol === "http:" || parsed?.protocol === "https:") && listed;
}
```